The Base44 plugin for Claude includes five skills: `base44-cli`, `base44-remote-dev`, `base44-sandbox`, `base44-sdk` and `base44-troubleshooter`. They appear under "What's included" on the plugin's page in the Claude plugin marketplace on claude.com. The plugin as a whole is for building and deploying Base44 full-stack apps, and each skill covers one part of that work.